Intermediate developers and business analysts are the stated target audience for one of the projects in Anthropic's claude-cookbooks GitHub repository. Its subject matter is Finance & Analytics, approached through practical business applications. That project is the Skills Cookbook, which shows how Claude's Skills generate Excel, PowerPoint and PDF documents, and both the audience and the focus domain are recorded in its skills/CLAUDE.md guide.